**`inputNeededNotifEnabled` and `preferredNotifChannel` in `~/.claude.json`**

`inputNeededNotifEnabled` (phone push notifications when a permission prompt or question awaits input) and `preferredNotifChannel` (how Claude Code notifies about completed tasks and waiting permission prompts) can each go in any Claude Code settings file: user, project, local, or managed. For both keys, Claude Code additionally reads a value that older versions left in the global config file, `~/.claude.json`.